**Q: Two quick ones. Can Claude help figure out what's wrong with the Claude Code session I'm in? And does switching models still wait in the queue?**

A: Claude Code 2.1.30, released on February 3, 2026, answered both. For troubleshooting, it added the `/debug` command, with which Claude helps troubleshoot the current session. Type it at the prompt:

```
/debug
```

As for switching models, your memory of queuing reflects older behavior. The same 2.1.30 release changed the `/model` command to execute immediately instead of being queued, so on that version or later the command no longer waits its turn.